# Worked example: removing a finished batch on Google Cloud (Anthropic managed)

A developer runs Message Batches on Google Cloud (Anthropic managed). The batch `msgbatch_013Zva2CMHLNnXjNJJKqJ2EF` has finished processing, which is the condition for deleting it, and she wants it removed.

She stores that ID in `MESSAGE_BATCH_ID`, her project in `ANTHROPIC_GOOGLE_CLOUD_PROJECT`, and her workspace ID in `ANTHROPIC_GOOGLE_CLOUD_WORKSPACE_ID`. All three end up in the URL path. For authentication, the command asks gcloud to print an access token from her application-default credentials and sends it as a bearer token.

```bash
curl https://claude.googleapis.com/v1/projects/$ANTHROPIC_GOOGLE_CLOUD_PROJECT/locations/global/workspaces/$ANTHROPIC_GOOGLE_CLOUD_WORKSPACE_ID/invoke/v1/messages/batches/$MESSAGE_BATCH_ID \
    -X DELETE \
    -H 'anthropic-version: 2026-10-21' \
    -H "Authorization: Bearer $(gcloud auth application-default print-access-token)"
```

The call returns status 200 and a `DeletedMessageBatch` object:

```json
{
  "id": "msgbatch_013Zva2CMHLNnXjNJJKqJ2EF",
  "message_batch_id": "msgbatch_013Zva2CMHLNnXjNJJKqJ2EF",
  "type": "message_batch_deleted"
}
```

She sees `"message_batch_deleted"` in `type`, the fixed value for a deleted Message Batch, and logs the ID from `message_batch_id`, since `id` is deprecated.

Had the call failed, she would have inspected `error.details.error_code` in the response body. The Delete a Message Batch endpoint can return `claude_code_key_creator_not_member` or `organization_on_hold` there, each with HTTP status 400. Her handler also has a fallback branch, because any method can return the general HTTP errors as well.